`agent`, `environment_id` and `initial_events` all have to appear in a request that creates a scheduled deployment (an agent on a recurring cron schedule) in Claude Managed Agents (beta). The first two take the same shapes that `sessions.create` accepts. The third is a list that needs at least one starting event, either a `user.message` or a `user.define_outcome`. These are the three fields as they appear in a JSON request body sent from a shell:

```json
"agent": "$AGENT_ID",
"environment_id": "$ENVIRONMENT_ID",
"initial_events": [
  {"type": "user.message", "content": [{"type": "text", "text": "Triage tonight's queue."}]}
]
```